**Do I write "10" for a $10 session limit?**

*Setting a spending cap on a Claude Managed Agents session in Python. I was about to put `"amount": 10`.*

The amount is a string in cents, so $10 is written `"1000"`. It sits inside `max_list_cost` next to the currency, in a `budget` of type `limit` that you pass when creating the session. Below, `orchestrator` and `env` are an existing agent and environment.

```python
import anthropic

client = anthropic.Anthropic()
BETAS = ["managed-agents-2026-04-01"]

session = client.beta.sessions.create(
    agent=orchestrator.id,
    environment_id=env.id,
    budget={"type": "limit", "max_list_cost": {"currency": "USD", "amount": "1000"}},
    betas=BETAS,
)
```

List cost is the token cost at public list rates. In a multiagent session the cap covers the whole team across every thread, and the session pauses when it gets there. Managed Agents is in beta, which is why the call includes `betas`.